"AI doesn't reduce responsibility, it changes where it sits," said Sophie Cornay, who also said that "Regulation is our moat." In her account the agent prepares, recommends and gives insights while the decision stays with the user. The design follows that view: actions with a financial or customer relationship impact wait for user confirmation, a review screen presents just enough to approve a transfer or judge an insight's data, and deterministic checks accompany the model on the most sensitive use cases. Cornay is Business Unit Manager of the AI Lab that built these controls into Qonto's Claude-powered agents.